**Troubleshooting role specs drafted in Claude Cowork**

These entries apply when Claude Cowork interviews a hiring manager (the intake) and writes a role spec.

**The spec reads as if it were inferred from the job title.**
Check whether the prompt asked for an interview before drafting. Include "walk me through the intake" so that your answers become the material for the spec.

**Requirements remain fuzzy, such as "strong communicator."**
Add "push back where I'm vague." That line gives Cowork permission to notice when such a phrase needs to become a signal you can test.

**Managers get different formats or level definitions.**
Look at the working folder, the folder on your machine that Cowork is pointed at. The role spec template, leveling guide, and team charter belong there together. Cowork reads them during the intake and writes the completed spec back to that folder, and shared files give "our standard format" and the level one meaning across managers.

**Structure or tone differs from what you wanted.**
Drop an example you like into the folder. Cowork follows its structure and voice.

**You can't tell which parts need the closest review.**
Put "flag anything you're not confident about" in the prompt, then read the flagged parts first.

**You give the same corrections on every run.**
A plugin skill such as `/recruiting-pipeline`, the intake skill in the Human Resources plugin, is only a starting point. Customize it, or save your work as a skill of your own:

```
Make what we've done in this task so far into a skill, or edit the /recruiting-pipeline skill with my feedback.
```

After a few minutes of conversation, the skill runs with your standards.